A warehouse picker whose shifts have been cut wants to look for more hourly work, and she would like to do it in the Claude conversation she already has open. The Claude marketplace has a listing that fits: Snagajob, at claude.com/marketplace/plugins/snagajob, which carries the tagline "Find your next job." The listing says it lets people find hourly jobs on Snagajob without leaving the chat, so she can look for openings in the same place she is already typing. To set it up, she goes to the Snagajob page in the Claude marketplace and clicks the "Add to Claude" button, which opens in a new tab. With Snagajob in the conversation, her search for hourly jobs can happen there.